A bioinformatics researcher named Wei has a Python MCP server and a well-worn paragraph of instructions for reformatting lab notes. He wants clients to pick those instructions by name but doesn't know how to register them.

MCP prompts, which are reusable instructions a server offers to clients, are declared in Python with the `@mcp.prompt()` decorator. The decorator takes a `name` and a `description`, and the function beneath it returns a list of messages that make up the complete prompt:

```python
from mcp.server.fastmcp.prompts import base

@mcp.prompt(
    name="format",
    description="Rewrites the contents of the document in Markdown format."
)
def format_notes() -> list[base.Message]:
    return [base.UserMessage("Reformat the notes with markdown syntax.")]
```

Wei would replace the short sentence with his full, tested paragraph.